Requests that Claude Code, Anthropic's agentic coding tool, sends through an LLM gateway have said which Claude Code app is in use since version 2.1.346. The app's name travels inside `metadata.user_id`, and setting `CLAUDE_CODE_ATTRIBUTION_HEADER=0` leaves it out. The entry in `metadata.user_id` that carries the name of the app is called `cc_entrypoint`.